A Zoom Cobrowse setup passes a fast backend and UI inspection when three conditions hold: joining from the agent page uses the same Support PIN as the customer and yields an actionable response instead of a generic 404, the customer page displays just one Support PIN taken from the SDK event, and expected credential flags come back from the backend config endpoint. These are the quick checks of the Zoom plugin's Cobrowse 5-Minute Preflight Runbook.